Computer use on Claude Mythos 5.2 is declared with the `computer_toolset_20260801` toolset. A `tools` entry of the earlier type, `computer_20251124`, returns a 400 error on every platform except Amazon Bedrock, where it still works. When migrating from Claude Mythos 5.1 on any other platform, change the declaration and also update the agent loop for the toolset.